**Rolling back from version 5.2 to 5.1 of Fable or Mythos**

Going back one version within the family costs the newer reasoning for that request: thinking blocks from Claude Fable 5.2 or Mythos 5.2 aren't readable by Claude Fable 5.1 or Claude Mythos 5.1. The same holds for blocks from Opus 5.6, Sonnet 5.6, Sonnet 5.5, and Haiku 5.5, which the API drops unbilled and without failing. If the history's reasoning came from Opus 5.5, Opus 5, or a Fable or Mythos model at version 5.1 or 5, the 5.1 models use it.